# Design Note: Adding MCP Tasks to an Existing Client Library

**Context.** Our MCP client library has a method for `tools/call` that returns `CallToolResult`. We want to support the MCP Tasks extension, under which a server may reply with a `CreateTaskResult`, a handle to work whose result is fetched later by polling. The rules cited come from SEP-2663 (created 2026-04-27, Final), a historical record. The current MCP specification is authoritative.

**Obligation.** After negotiating the extension, the library MUST handle both `CallToolResult` and `CreateTaskResult` for any supported request it issues. A `CreateTaskResult` that answers an unsupported request type MUST be interpreted as an invalid response.

**Decision 1: keep the existing method.** SEP-2663 advises that code returning a fixed shape need not alter its public contract. Our method will poll behind the scenes and hand back only the final, completed result.

**Decision 2: add a lifecycle surface.** New implementation surfaces MAY expose the task lifecycle directly to applications able to use it, so we will offer one. Through it an application can read a task's optional `statusMessage`, which describes the current state under any status. Examples include progress while `working`, the blocked work under `input_required`, the reason behind `cancelled`, a summary on `completed` and error details on `failed`. That text MAY be shown to the end user or passed to the model.

**Decision 3: keep polling method-agnostic.** `tools/call` is the sole method with task-augmented execution in SEP-2663. Since future revisions may add request types and implementations SHOULD accommodate them, the polling component will not be tied to tool calls.